After moving her team's settings service to a new path, Priya added a forwarding rule from the old address. Claude Desktop stopped picking up configuration, even though the old link worked in her browser. The service is a bootstrap server, the HTTPS endpoint that returns each user's Claude Desktop configuration, and the app does not follow redirects when it calls one. Any `3xx` answer counts as an error. The reason is the bearer token in the request: refusing redirects stops a same-origin open redirect from exfiltrating it. Priya needs `bootstrapUrl` on each device to name the address that answers directly, or she needs the old path to serve the configuration itself. Her handler also has to respond promptly, because the bootstrap request times out after 30 seconds.